Enterprise Frontier Safeguards (EFS) does not include the storage arrangement that Amazon Bedrock uses before a customer bucket is attached. In that earlier state, Bedrock keeps copies of the organization's prompts and responses in storage that AWS manages. The arrangement lasts until the organization connects its own Amazon S3 bucket, and it isn't EFS even if Bedrock lists EFS as `enabled`. EFS on Bedrock is a beta, with setup handled through AWS.